To show the attachments on a support ticket, Devon's helpdesk app pulls the company's whole file inventory from the Claude API and throws away everything except the handful of IDs stored with that ticket. It gets slower every week.

The beta Files API can do that filtering itself. List Files (`GET /v1/files`) takes an `ids[]` query parameter that restricts results to files whose `id` is in the list, up to 100 entries after de-duplication. It is mutually exclusive with `page` and `limit`, so Devon must drop both. The response is always a single page, with `next_page` null.

```bash
curl -g "https://api.anthropic.com/v1/files?ids[]=file_011CNha8iCJcU1wXNR6q4V8w" \
    -H 'anthropic-version: 2026-10-21' \
    -H "Authorization: Bearer $ANTHROPIC_API_KEY"
```

The `-g` flag stops curl from interpreting the brackets. IDs that don't resolve to a visible file, deleted files included, are silently left out.